A contractor brings a Windows 11 laptop to an engineering firm and installs Claude Desktop on 3P. The laptop has never been connected to the firm's Microsoft Entra tenant, and the support technician wants to know what it needs before the system account picker can offer a work account.

The firm uses brokered sign-in, where the operating system's own Microsoft sign-in component issues the token. On Windows that component is Web Account Manager (WAM), which is built in, so there is nothing to install. The device, however, must be Entra joined, Entra hybrid joined or Entra registered so that the broker has a work account to present. The technician arranges one of those three states. If a Conditional Access policy requires a compliant device, the laptop must also be marked compliant in Intune, or be hybrid joined, as that policy requires.